**What event names should I look for to see Files API activity, and will I see it when someone just browses the file list?**

When your organization's Compliance API is on, its Activity Feed records three Files API operations made from the Claude Console, a CLI sign-in or a Developer API key:

| Operation | Request | Activity type |
| --- | --- | --- |
| Upload | `POST /v1/files` | `platform_file_uploaded` |
| Content download | `GET /v1/files/{file_id}/content` | `platform_file_content_downloaded` |
| Deletion | `DELETE /v1/files/{file_id}` | `platform_file_deleted` |

Browsing won't show up, because listing files and retrieving file metadata aren't recorded. Operations that happen while the Compliance API is off aren't recorded either, and those records can't be recovered later. Turn the Compliance API on before you rely on this audit trail.